**`sandbox_egress_restricted`**

`sandbox_egress_restricted` is an error code that the Claude API's Delete Service Account Workspace Member endpoint can return, with HTTP status 403. The code appears in the response body as the value of `error.details.error_code`. That endpoint removes a service account from a workspace, and like any method it can also return the general HTTP errors of the Claude API.